**I learn best from cases. Could you show a few hit-and-miss patterns for Claude requests mixing 1-hour and 5-minute cache breakpoints, and the billing for each?**

Three positions drive the bill: `A` ends the cache read, `B` ends the 1-hour write, and `C` ends the 5-minute write.

| Breakpoints in order | Positions | Charged as |
|---|---|---|
| 1h hit, 1h miss ×3, 5m miss | `A` first breakpoint, `B` fourth, `C` fifth | Read, then 1-hour write, then 5-minute write |
| 1h miss ×4, 5m miss | `A` = 0, `B` fourth, `C` fifth | 1-hour write, then 5-minute write |
| 1h miss, 5m hit | `A`, `B`, `C` all at the final breakpoint | Cache read only |

In the third request the missed 1-hour breakpoint lies inside the prefix that was read, so it triggers no write.